When a web app inside the Zoom client needs its state shared across the participants of a meeting, the Zoom Apps SDK (`@zoom/appssdk`) offers Collaborate Mode. A different need arises when instances of the same app must pass messages to each other, such as an instance in the main Zoom client and one in a meeting. For that case, as the Zoom plugin's `zoom-apps-sdk` skill describes it, the SDK feature to use is App Communication.